Routines are a feature of Claude Code. The abstract for Anthropic's Code with Claude session on proactive agent workflows describes what they do to the tool: they turn it into "a proactive teammate" that reads a developer's repository and opens a PR, a pull request, before the developer has opened their laptop. In that description the work starts without the developer sitting at the keyboard, and the result waiting for them is a pull request against their repo.